A chief technology officer is deciding whether to let hundreds of engineers run agents with fewer approval stops, and she wants advice from someone who has done it at scale. Evan Magnussen is platform engineering manager at Garner Health, which rolled out Claude Code to all 550 employees. In Anthropic's August 7, 2026 article "Running auto mode in production," his advice to other enterprises rolling out auto mode, the Claude Code setting where a classifier evaluates each action instead of a person approving every command, was to lean in and build the right controls. The aim, as he framed it, is to empower engineers while ensuring safe deployment. At Garner, he pointed to telemetry and relatively standard workflows as the reasons the company has much more confidence.